At a car-wash franchise, every Kubernetes change normally flows from a repository through a deployment tool that keeps the cluster matching it. The engineer upgrading the membership-support agents plans to run `kubectl` by hand that night and wonders whether the tool can stay as it is.

It can't. During a Kubernetes upgrade of self-hosted Claude Managed Agents, automated sync from Argo CD or a similar tool can undo manual changes and restart components that were stopped on purpose, such as the dispatcher or the servers.

The engineer turns automated sync off before stopping any running work. It stays off until two conditions hold: everything runs again, and the tool's source matches what was deployed.